A weather lookup written by a developer takes one mandatory argument, a city and state. To let Claude call it through the Claude Messages API, the developer describes the function as an object with a `name`, a `description` and a schema of its arguments, shown here for the Python SDK:

```python
weather_tool = {
    "name": "get_weather",
    "description": "Get the current weather for a given location.",
    "input_schema": {
        "type": "object",
        "properties": {
            "location": {"type": "string", "description": "City and state, e.g. San Francisco, CA"}
        },
        "required": ["location"],
    },
}
tools = [weather_tool]
```

Passed in the request's `tools` parameter, this object with its `input_schema` is a user-defined client tool, which the developer's application runs.